`BetaClaudeTagBundleCredentialAuth` is the type in Anthropic's beta organization API that describes how a Claude Tag Bundle credential authenticates. It is one of 11 listed types, among them `BetaClaudeTagBundleCredentialBearerAuth`, `BetaClaudeTagBundleCredentialBasicAuth` and `BetaClaudeTagBundleCredentialAnthropicOIDCAuth`. The list is not closed: a response can have a type that is not listed.